**Briefing for a newly assigned Safety Case reviewer**

You have been named as a reviewer for a Claude Platform workspace that runs Enterprise Frontier Safeguards (EFS), a beta program. This briefing explains why the role exists and what you will have to work with.

*Why the job falls to us.* EFS never runs alongside Anthropic Human Review. The Claude Console switches that review off for the workspace at the moment the EFS settings are saved. From then on, any Safety Case that Anthropic sends is the organization's to review, which is why specific people have to be chosen for it.

*What you can open.* Two kinds of material are meant for the team to read: Transcripts and Safety Cases. Anthropic delivers both to the bucket selected under **Safety Case and Transcript storage**.

*What you can't open.* The workspace also produces Sealed Safety Data, meaning prompts, responses, and model reasoning encrypted in Anthropic's format. It goes to the bucket under **Sealed Safety Data storage**. The organization owns that bucket, but its objects are unreadable to the team, so they can't stand in for a Transcript.

*Two questions for your Organization Admin before you start:*

1. Which value does **Safety Case and Transcript storage** show? The setting is optional and may have been skipped at setup. If it reads **Not copied to your storage**, Safety Cases reach the team only when the organization has access to the Safety Cases API. A bucket can still be selected there later.
2. Was the Compliance API on before the first request, and has it stayed on? Any request made while it was off has no Transcript, and the team can't review it later.